The Claude Platform web fetch tool has four mitigations to consider when data exfiltration is a concern:

- Disable the tool entirely.
- Use the `max_uses` parameter to limit the number of fetches in a turn.
- Use the `allowed_domains` parameter to restrict fetching to known safe domains.
- Use the `url_sources` parameter to stop client-side tool results from counting as a source of fetchable URLs.

Web fetch in Managed Agents comes without `max_uses`.